`warm` and `hit_ratio` are the `prompt_cache` fields that summarize the cache state most directly in Claude Code's status line JSON. A short status line usually displays just one or two fields from that object, which requires Claude Code v2.1.251 or later. The same statistics are visible in the terminal: run the `/usage` command and look at its `Prompt cache (main)` line.